A school administrator generates slides listing every bus route. The table is long enough to spill onto extra slides, and it runs off the slide and ignores the area set aside for it.

The pptx skill in Anthropic's anthropics/skills repository explains the behavior. In pptxgenjs, `addTable({ placeholder })` takes only the placeholder's x and y, so `w` must always be passed. When the table auto-pages onto continuation slides, it ignores the placeholder altogether and runs off the slide.

The skill lists what else is needed for an auto-paging table. Pass `x`, `y` and `autoPageSlideStartY`, setting the last to the same value as `y`; otherwise continuation pages are laid out from the top margin. Give the layout a `margin` whose bottom clears the footer. Finally, fill the titles of the continuation slides through `slide.newAutoPagedSlides`. With those in place, the route list stays inside its frame on every page.